`ToolParam`, `StopReason` and `tool_result` mark the stages of a manual tool loop in the Claude API's Go SDK. Tools are defined with `ToolParam`, each response's `StopReason` is checked, the application executes the tools, and `tool_result` blocks are fed back. Async tools also need a manual loop, because the beta tool runner doesn't support them, but they follow a separate async-tools pattern and not this standard loop.

```go
addTool := anthropic.ToolParam{
    Name:        "add",
    Description: anthropic.String("Add two integers"),
    InputSchema: anthropic.ToolInputSchemaParam{
        Properties: map[string]any{
            "a": map[string]any{"type": "integer"},
            "b": map[string]any{"type": "integer"},
        },
    },
}
tools := []anthropic.ToolUnionParam{{OfTool: &addTool}}
```